The `;filename=` suffix is how a cURL request attaches a name to a file while uploading a custom Agent Skill (a folder of instructions, scripts and resources) to Claude Platform. The attached name is what identifies the file in the upload. In the SDKs, the file name arguments serve the same purpose as this suffix.